Wet-lab scientists and principal investigators (PIs) follow quickly after seeing a colleague run an analysis they could not have run themselves. Anthropic describes that as its early-access pattern for Claude Science. It treats computational biology and bioinformatics as the natural starting point and suggests 2–3 teams there, with analysis-heavy, standard-shape work and a motivated lead already pushing on AI. The Claude Science adoption roadmap calls these teams champion groups.